An admin who needs to see security-relevant events for a particular time range, for specific users, or for certain API keys can filter on any of those when fetching activity logs on the Claude Platform. The logs come from an activity feed that records such events across the whole organization. Anthropic supplies this feed through the Compliance API, which it announced for the Claude Platform on March 30, 2026.